Mateo's research project has ended, and the weekly literature summary that Claude prepared for him is no longer needed. He hesitates to remove it because the past sessions contain notes that he may cite in his thesis. His plan is to copy each one into a document first.

Removing the job won't destroy those sessions. The summary is a local scheduled task in Claude Code Desktop, and **Delete** on its detail page removes the task while the sessions it created are archived, not deleted.

He opens the **Code** tab, clicks **Scheduled** in the sidebar (**Routines** if the earlier name is shown), clicks the task, and chooses **Delete**. The folder that holds the task's prompt file, `SKILL.md`, also stays on disk at `~/.claude/scheduled-tasks/<task-name>/`, or under `CLAUDE_CONFIG_DIR` if he set that variable, unless Mateo deletes it himself.